The quick start path in the zoom-oauth skill of the partner-built Zoom plugin (anthropics/knowledge-work-plugins) gives newcomers to Zoom OAuth seven ordered steps: run preflight checks (`RUNBOOK.md`), choose a flow, understand the token lifecycle, implement the flow, fix redirect URI issues, implement token refresh, and troubleshoot errors in the 4700-4741 range. Refresh token rotation is flagged as a common pitfall. The four flows are S2S (Server-to-Server) for backend automation, User for SaaS apps, Device for no-browser devices such as TVs and kiosks, and Chatbot. Mobile apps and single page apps (SPAs) use PKCE (Proof Key for Code Exchange).